A research lab's workstations run Linux, and the sysadmin, Olumide, wants Claude on them to go out through the lab's proxy. He already keeps Claude's settings in a file on each workstation.

Claude Desktop on 3P (1.44121.1 or later) pins a proxy on Linux through the `egressProxyUrl` key. Olumide adds it alongside the other settings in `/etc/claude-desktop/managed-settings.json`:

```json
{
  "egressProxyUrl": "http://proxy.example.com:8080"
}
```

He then quits and reopens Claude Desktop, because the key is read once at launch. A local configuration file on any platform takes the same JSON, so the snippet also serves for one on a Mac or Windows PC.

One limit matters on his machines: the pin covers the app and the Claude Code agent, but on Linux no proxy settings reach the sandboxed shell, and its commands connect directly.